# Decision guide: what to do with a waiting MCP elicitation (Amazon Bedrock)

In Managed Agents on Amazon Bedrock (beta), an `agent.mcp_elicitation` event pauses a tool call until a person acts for the MCP server, for instance by consenting at a link. The application shows the request and replies with a `user.mcp_elicitation_response` that carries the elicitation's `id` in `mcp_elicitation_id`.

| Situation | What to do | Outcome |
|---|---|---|
| The person has not acted yet | Keep waiting | No default answer applies and no timer runs out |
| Your application has completed the consent | Send `accept` | The service makes the tool call again with the same input |
| The person needs a new link | Send `accept` | A new link comes only if the MCP server asks again |
| The person said no | Send `decline` | The tool call ends with an error result |
| The person left without choosing | Send `cancel` | The tool call ends with an error result |
| A `user.interrupt` reached the thread | Close the prompt | The call ends with an error result, and later answers are not applied |
| The session is terminated or archived | Close the prompt | It accepts no events, so no answer is possible |
| A recorded answer has an unfamiliar `response.type` | Treat the elicitation as answered | More types can be added |

Take care with `accept`: if the first call already changed something, the repeat can make that change twice, and `accept` does not prove that consent succeeded. If the tool has been removed or disabled, or its `mcp_servers` entry changed, the call is not repeated and ends with an error result.